**Decision guide: what to build once Claude Cowork is connected to your tools**

Claude Cowork lets Claude complete tasks autonomously, and connectors give it access to tools such as Slack or Gmail. HubSpot leaders interviewed by Anthropic described several ways to use those connections, each suited to a different situation.

**If nothing is connected yet,** start there. Daniel Jacobson, HubSpot's Director of Product Management for Developer Products, advised: "Wire up connectors before you spend time prompting." Jacobson's reasoning was that leverage comes from the model with access to Slack, transcripts, Calendar, issue tracker and Gmail, not from the model alone.

**If the team is curious but not yet convinced,** consider a Mission Control Dashboard. Jon Blackwell, Manager of Business Systems at HubSpot, recommended it as an early win. It depends on connections already being configured (Blackwell listed Google Drive, Asana, Slack and calendar), after which Claude can pull context from all of them into one place. Blackwell described it as low in effort and high in visibility, said it makes the power of connected context tangible, and noted that it tends to be the point at which teams become convinced.

**If the goal is a recurring daily summary,** two HubSpot views apply. Jacobson rated a daily briefing built on live data as worth ten generic productivity tools. Sejal Parikh, Staff Product Manager, runs a daily reflection skill at the end of the day and called it the one skill Parikh would never give up. Its inputs are Gmail, Calendar, Fellow, Slack, Google Docs and Linear. Its output is a short recap in which the top follow-ups are already drafted in Parikh's voice.